# Handoff memo: your first task on the library-lending agent

You are taking over our lending assistant, which runs `claude-sonnet-5-5` on the Claude API. It calls one tool to look up a title and another to place a hold. We want it to weigh the lookup result before it places anything.

**The approach.** Use thinking, Claude's reasoning before it answers, together with tool use in the same agent. The combination lets Claude reason in the gap after one tool call and before the next. Agent work is among the tasks where thinking helps most, because the answer depends on steps. Thinking adds no facts that Claude lacks, so availability still has to come from the lookup tool.

**What to read.** Work through Anthropic's example "Build an agent that thinks across tool calls." Its project is a small inventory agent, not a library, but the two properties we need are there: it reasons between tool calls, and its reasoning survives from one turn to the next. The second property matters when a patron follows up with "reserve the other edition instead," because the end of a turn need not erase the earlier reasoning.

**What to leave for later.** "Streaming thinking summaries" is Anthropic's example for a different need, which is showing thinking as it arrives before the answer. We have no reasoning panel yet. Pick it up if we add one.

**Rules for your implementation.**

1. Store thinking blocks and send them back during the tool loop. This is required.
2. Send them back on other turns too. This is recommended, since models that keep earlier blocks use that reasoning.
3. Start without a "think step by step" instruction. If answers are shallow, raise effort first, then steer thinking from the prompt.